**Why does connector usage list a plain lowercase `atlassian` when nobody here set up anything with that exact name?**

The Claude Enterprise Analytics API normalizes connector names across sources before reporting them in the connector usage endpoint. Variants of the same name are reported under a single form, so `Atlassian MCP server`, `mcp-atlassian`, and `atlassian_MCP` all appear as `atlassian`. The value you see is that normalized name, which may not match the label anyone typed. When you join connector usage to your own inventory or search the results in code, match on the normalized value returned by the endpoint, such as `atlassian`, instead of the original spelling.